# Recipe: one Managed Agents sandbox with all six package managers

**Goal:** give an agent a cloud sandbox where system, Rust, Ruby, Go, Node.js and Python packages are installed before the agent uses it.

**Applies to:** Claude Managed Agents (beta), `type: cloud` environments, Python SDK. An environment is the sandbox configuration that sessions reference.

```python
environment = client.beta.environments.create(
    name="polyglot-toolchain",
    config={
        "type": "cloud",
        "packages": {
            "apt": ["graphviz"],
            "cargo": ["hyperfine@1.18.0"],
            "gem": ["rails:7.1.0"],
            "go": ["golang.org/x/tools/cmd/goimports@latest"],
            "npm": ["express@4.18.0"],
            "pip": ["sqlalchemy==2.0.30"],
        },
        "networking": {"type": "limited", "allow_package_managers": True},
    },
)
```

**How the lists are written.** Each key under `packages` names a package manager and holds a list of strings. Pinning a version is possible, and the separator is not uniform. An at sign joins name and version for `cargo` and `npm`, a colon does it for `gem`, and `pip` takes a double equals sign. A `go` entry is a module path, here ending in `@latest`. The `apt` list holds system packages, which apt-get installs.

**Which manager goes first.** The managers run in alphabetical order, so `apt` leads, followed by `cargo`, `gem`, `go` and `npm`, with `pip` last. The keys above happen to be written in that sequence.

**The line that cannot be dropped.** `limited` networking restricts the sandbox's outbound access. When an environment uses that mode and specifies `packages`, `allow_package_managers` has to be `true` inside `networking`. Without it, the API rejects the request with a 400 error.